# Questions about missing data in a Claude Messages API trace

*The Claude API's `anthropic.messages.create` span has no parent. Why?*
The API takes the parent from the request's `traceparent` header and leaves the span parentless when the header is absent. For a request from the Anthropic SDK, the header holds the SDK's OpenTelemetry span, and the API span becomes that span's child.

*Why is the SDK span at the top of the trace?*
No span was current in the application when it called the method. If one is current, the SDK span nests under it.

*Where are the model and tool steps?*
Look under the API span. Its children are `anthropic.model_request` spans, an `anthropic.compaction` span for each compaction, and a tool span for every use of a server tool or MCP connector tool that the API runs in the request. MCP client spans are children too, apart from those for tool calls.

*The spans have no message text.*
Attributes tagged Content appear only on spans with Full content, whether the SDK or the API emits them. Content that Anthropic's safeguards withhold from a response is also absent from the API's spans.

*The text is there but cut short.*
Check whether `anthropic.content.truncated` is `true`. The SDK and the API set it when they shorten oversized content to fit the content limits.

*Do the per-cache write counts cover a whole streamed response?*
Not on the SDK span. There, `anthropic.usage.cache_creation.ephemeral_5m_input_tokens` (5-minute cache) and `anthropic.usage.cache_creation.ephemeral_1h_input_tokens` (1-hour cache) count only tokens written before the first output token. The two attributes exist only on spans for Messages API requests.